On a warehouse operations team, two people have the same complaint. Marco, a shift planner, keeps putting off his progress write-up because it means switching to another application. His manager, Dana, has evaluations to write and a difficult talk with a team member to get ready for, and she dislikes the same switching.

The Lattice plugin on the Claude marketplace addresses both of them. Its listing says that Lattice MCP, which connects performance-management context into Claude, lets employees submit updates and lets managers draft stronger reviews and prepare for people conversations, all without leaving the conversation. For Marco, that means submitting his update from Claude. For Dana, it means drafting reviews and preparing for her talk in the same place. The description of the reviews as "stronger" is the listing's own claim.